**Per-command `allowed_domains` in Claude Code**

`allowed_domains` is a per-command option that Claude Code 2.1.271 added to three tools: Bash, PowerShell and Monitor. It applies in auto mode with sandboxing. The hosts that a command needs are reviewed together with the command itself, and they are then opened for that one command alone. Hosts other than those are refused.